The morning snow report at a ski resort is drafted by a Java program that calls Claude twice: once for conditions, once for lift status. Its traces show only the second call. The developer had placed the monitoring setup between the two.

OpenTelemetry tracing with the Anthropic Java SDK depends on order. The tracer provider, which holds the span processors and exporters, must be registered before the first call that should be traced. Build it, register it globally, create the client, make the calls, and close the provider last:

```java
var tracerProvider = SdkTracerProvider.builder()
    .addSpanProcessor(SimpleSpanProcessor.create(LoggingSpanExporter.create()))
    .build();
OpenTelemetrySdk.builder()
    .setTracerProvider(tracerProvider)
    .setPropagators(ContextPropagators.create(W3CTraceContextPropagator.getInstance()))
    .buildAndRegisterGlobal();

var client = AnthropicOkHttpClient.fromEnv();
// both report calls go here
tracerProvider.close();
```

Moving the registration above the conditions call puts both requests after it.